**Q: Why do the official Zoom Meeting SDK web samples start two dev servers instead of one? It seems like extra work.**

According to the zoom-meeting-sdk-web skill in the partner-built Zoom plugin, the official samples use this two-server pattern for development because COOP/COEP headers can break navigation. COOP and COEP are `Cross-Origin-Opener-Policy` and `Cross-Origin-Embedder-Policy`, the isolation headers that enable SharedArrayBuffer.

The main app server, on port 9999, serves index.html without isolation headers, so navigation works normally. The meeting server, on port 9998, serves meeting.html with the isolation headers and SharedArrayBuffer support. The main server proxies `/meeting.html` to the meeting server:

```javascript
proxy: [{
  path: '/meeting.html',
  target: 'http://YOUR_MEETING_SERVER_HOST:9998/'
}]
```